**I'm new to the email-agent demo. What does the simplest time-triggered handler look like?**

The example to copy in the email-agent demo (anthropics/claude-agent-sdk-demos) is the TypeScript listener with id `daily_summary`, which listens for the cron-based `scheduled_time` event. A listener's handler is the async function that runs when its event fires, and this one sends a single greeting:

```typescript
export async function handler(data: { timestamp: Date }, context: ListenerContext): Promise<void> {
  await context.notify(`Good morning! Daily summary for ${data.timestamp.toDateString()}`);
}
```

The first parameter, `data`, holds a `timestamp`, which `toDateString()` formats for the message. The second, `context`, is the `ListenerContext`, and its `notify` method shows the user a notification. No options object is passed here, since that argument is optional. The cron schedule is set in the scheduler configuration, not in this file.